Three concurrent sessions call for three running copies of `./start.sh` in Anthropic's claude-quickstarts self-hosted Docker demo, whether in separate terminals or on separate hosts; the environment works as a queue and distributes sessions among them. The one-to-one ratio follows from how the `ant` CLI treats work items: the moment the `--on-work` script returns, the item is stopped. To keep a session alive, `on-work.sh` must therefore remain attached to its container until exit, which occupies the `ant beta:worker poll` process for that whole time.